Weighing a real decision through ten named problem-solving habits at the same time is the task assigned to a skill named `genius-council`. It is the only item under "What's included" for the Genius Council plugin, which Lex from SigmaStudioz offers through the Claude marketplace on claude.com. The entry is labelled as a Skill.